**Claude Code sandbox helper programs and credentials**

The Claude Code sandbox starts programs for its own use, its network bridge among them. Claude Code 2.1.325 (November 13, 2026) changed these to run with neither Claude Code's sign-in tokens nor its API keys in their environment. A related change removed the mTLS client key's passphrase from the environment of ripgrep, local git commands and the sandbox runtime's own helper programs.